Can hand-placed cache tags and the hands-off mode live in one request? The developer of a brewery inventory assistant asks this because the tool list and brewing handbook are already tagged, and the chat with staff keeps growing. The Claude API supports the mix: explicit `cache_control` markers on content blocks work alongside the top-level `cache_control` field that enables automatic prompt caching, where that feature is available.

Two combinations return a 400 error. In the first, explicit markers already occupy all 4 breakpoint slots, so the automatic breakpoint has no slot left. In the second, the last block has an explicit marker whose TTL (cache lifetime) differs from the top-level field's. The brewery request stays valid with at most three explicit markers and no conflicting TTL on its final block:

```json
{
  "cache_control": {"type": "ephemeral"},
  "system": [
    {"type": "text", "text": "<handbook>", "cache_control": {"type": "ephemeral"}}
  ],
  "messages": [...]
}
```